**Does `POST /v1/user_profiles/{id}` behave like a PUT? I only need to change `access_type` and I'm afraid of blanking everything else.**

It doesn't overwrite the whole record. On Claude Platform, updating a user profile changes the fields in your request and nothing more, so a body holding only `access_type` leaves the rest intact. What happens to a field you do send depends on the field:

- `name` and `access_type`: the new value takes the place of the stored one.
- `external_user_details`: each field you include replaces its stored value. Sending `null` to clear one is rejected with a `400`.
- `metadata`: merged one key at a time.

Call it whenever an end customer's details or account status change, such as after a rebrand or when you suspend their account.